**Escaping quotes in JSON bodies for shell calls to Claude is wearing me out. Does Anthropic's `ant` CLI still make me write the JSON myself?**

No. With `curl` you hand-write the JSON body, while `ant` assembles the Claude API request body for you from typed flags or from YAML that you supply on stdin. A flag-based request looks like this:

```bash
ant messages create \
  --model claude-opus-5-6 \
  --max-tokens 1024 \
  --message '{role: user, content: "Suggest a name for a bakery"}'
```

Text that already sits on disk has its own shortcut. An `@path` reference, meaning `@` followed by a file's path, tells `ant` to inline that file's contents into a string field of the request.